**Q: I assumed one generic "legal analyst" system prompt covers every contract type. Is there any point in changing it for subleases?**

The Claude Cookbook's summarization guide does change it. Its general legal summarizer uses "You are a legal analyst known for highly accurate and detailed summaries of legal documents." The sublease version, `guided_sublease_summary`, narrows the role to the field and the document type. In Python, the call looks like this:

```python
response = client.messages.create(
    model=model,
    max_tokens=max_tokens,
    system="You are a legal analyst specializing in real estate law, known for highly accurate and detailed summaries of sublease agreements.",
    messages=[{"role": "user", "content": prompt}],
    stop_sequences=["</summary>"],
)
```

Here `model` defaults to `claude-sonnet-5-5` and `max_tokens` to 8192. The tailored system prompt is paired with a user prompt, held in `prompt`, that lists six sublease-specific aspects such as term and rent.